After importing a remote server, Ingrid opened her catalog, the file that holds the MCP Inspector's server list, expecting to find the whole JSON description copied inside. It wasn't there, and she wondered whether the import had half failed. It worked as designed. When the MCP Inspector web client (since 2.21.0) imports from a Server Card, it saves the server as an ordinary Streamable HTTP or SSE entry with its URL and headers. The card itself is never stored.

One card-specific item is kept: where the card came from, recorded in the catalog's `serverCard` field so that the card can be found again. Once Ingrid connects, the **Server Card** section of **Connection Info** gets the card from that saved location or, failing that, from the reserved `<server URL>/server-card`.